**The async call reference is visible, not secret**

The short reference is a label that the Claude API gives each async tool call, meaning a custom tool call answered first as running and later with its outcome. Although only Claude uses it, it isn't confidential. It can turn up in Claude's responses or in its thinking, and anyone able to read those, the application's users for example, can see it. The presence of a reference doesn't prove that a result is real.